Midway through a load test of her recipe MCP server, Hana opens a second terminal and asks mcpdo to list the server's tools on the same connection. The command just sits there, and she wonders whether the server has hung under the traffic.

The wait is expected mcpdo behavior. An mcpdo connection runs one call at a time, and an `mcpdo tools/call --load` run counts as a single call however many requests it sends. A later command on that connection, such as `tools/list`, starts only when the load run ends.

Other connections are unaffected, so Hana can send her command over a different connection if she needs an answer mid-run. A `logging/tail` or `resources/subscribe` stream that is already running is also unaffected, so she can start a log stream before the load run to watch the server during the test.